`tres-erp-rule-suggestions` is the TRES Finance plugin skill for Claude Code that guides users through creating ERP (enterprise resource planning) accounting rules for crypto organizations. Through the TRES MCP (Model Context Protocol) connection it fetches wallets, the chart of accounts, existing rules and transaction profiles. From these it proposes a layered rule set, with inventory, behavioral and fee/gain-loss layers, aligned to the organization's cost basis mode. The rules are applied via `upsertRule` after approval.